**I'm new to YAML. I listed my servers with dashes under `routes` for my Claude Platform MCP tunnel, and now the proxy quits with `cannot unmarshal !!seq into map[string]string`. What format does it want?**

Dashes produce a YAML list, and the proxy expects `routes` to be a map, where each key is a route name and each value is a URL. The inline form is `routes: { name: http://host:port }`. The block form has one `name: URL` pair per line and no dashes:

```yaml
routes:
  mcp: http://your-mcp-server:8080
```

Rewrite the entries that way and start the proxy again. This holds for the proxy used with MCP tunnels, a research preview feature on Claude Platform.